To print Claude's answers, Siobhán's museum-guide prototype grabs the first item of the reply and assumes that it holds the text. The shortcut has worked in each of her tests, and a teammate still flags it in review.

The teammate has a reason. A Claude API `messages.create` response carries its `content` as an array of blocks, each with a `type`. A basic text reply usually has just one block of type `text`, which is why the shortcut appears to work. Claude can also return multiple blocks, such as text, tool calls and thinking, so code should always loop over the content and check each block's type. With the Anthropic TypeScript SDK, Siobhán replaces her shortcut with this loop, which prints only the text blocks:

```typescript
for (const block of response.content) {
  if (block.type === "text") {
    console.log(block.text);
  }
}
```